**The row-level `ending_at` in Get Cost By Dimension**

`ending_at` on a row from the Claude API's beta endpoint `GET /v1/organizations/analytics/cost` marks the exclusive end of the period that the row covers, as an RFC 3339 UTC timestamp. When a time-bucket width is set, it is the end of that row's bucket. Without one, it is the requested `ending_at` rounded down to the hour. If the request omitted `ending_at`, the value is the earlier of now and `starting_at` plus 31 days, also rounded down to the hour.